Which format an owner's report page arrives in depends on a stored setting: `Output preference`, found in the `## Business context` block and governed by the shared rule in `../../shared/artifact-style.md`. Markdown is never the default choice. The page is the third deliverable, following a chat summary and an XLSX workbook, and those two still ship whatever form it takes. This is how Claude is told to finish delivery in the report-builder skill of Anthropic's Small Business plugin.